**A limit of `fork` on preserved thinking models**

`thread.fork()` on the Claude SDK's message thread helper (message threads are in beta) copies the conversation together with its thinking blocks. Updating a fork before its first turn is normally a valid way to get a different `system` or `tools`, which the helper otherwise refuses to change once the thread has a response. If the model has preserved thinking, those retained blocks make the fork unsuitable for that job. Take `thread.params` (`thread.Params` in C# and Go, `thread.params()` in Java, `$thread->params()` in PHP), omit the thinking blocks, and start a new thread.